**Why the UI can't be seen rendering until the server is hosted**

To watch a server's interactive UI appear in a Claude conversation, the MCP server has to be hosted at a location Claude can reach. Before that point, a developer still has something useful to test: a command-line check on the local machine can establish that the server advertises the UI as a host expects. These are the two stages of verifying an MCP App, and Claude's MCP Apps quickstart stops its hands-on steps at the local one.